**Does one Xero connector call return the whole month's transactions?**

Not necessarily, since each read returns a single page. The month-end-prep skill in Anthropic's Small Business plugin tells Claude to request the month in one call per bank account and one call per document type, then keep paging until the response says there is no more. For a Xero close, the register (the month's line-level record) is assembled from `get_bills`, `get_invoices` and `get_bank_account_transactions`. The mistake the skill warns against is stopping after the first page and calling the register complete.